Replit Agent 4, the Claude-powered agent from Replit, is deployed by teams from Zillow to Duolingo to ship internal tools, according to Anthropic's Replit case study. Amjad Masad, CEO and co-founder of Replit, described the change in pace this way: "What previously required weeks of developer time now happens in a single afternoon." He gave one company as an example: "AllFly rebuilt their entire application in days."